The minimal flow in the Zoom plugin's "Custom Meeting UI (Web)" guide has five steps for building a custom web interface around a real Zoom meeting:

1. Create a backend signature endpoint.
2. In the browser, create one `ZoomMtgEmbedded` client instance.
3. Initialize it with a real DOM container.
4. Join using the backend-generated signature plus meeting credentials.
5. Handle join/init errors explicitly in UI state.

`ZoomMtgEmbedded` is the Meeting SDK Component View import from which the client is created.